**I'd like to stop an agent from shoving a huge build directory into our repo. Can self-hosted Claude Managed Agents cap a push at, say, 500 KB?**

It can cap a push, but not that low. The setting `git.max_push_bytes` (`CMA_GIT__MAX_PUSH_BYTES`) is the largest number of bytes that a single push through the server can send, and its minimum is `1048576`, which is 1 MiB. Left alone, it is `2147483648` (2 GiB). Choose a byte value at or above the minimum, put it in the server's YAML settings file, and restart. On Docker Compose:

```bash
docker compose restart cma-server
docker compose ps cma-server
```

Check that the second command shows `healthy`, since the restart succeeds even if the server can't start.